**Q: Why would `git grep` run under the C locale when Claude Code runs it on my Mac?**

That is a deliberate change in Claude Code 2.1.314, and it is specific to macOS. The release changed `git grep` in most commands that Claude runs to use the C locale. The stated reason is to avoid a reported memory leak in macOS's regex library, which concerns files that aren't valid UTF-8. Two qualifiers matter. The change covers most of the commands Claude runs, not all of them, and Anthropic's changelog for Claude Code describes the memory leak as a reported one.